Students using a chemistry tutoring app stare at a spinner while the agent composes a long explanation, and then the whole answer lands at once. The developer wants words to appear on screen while they are being written.

Claude Managed Agents offers live previews for this: the session's event stream can carry deltas, which are partial pieces of a message in progress. In the Go SDK, under `client.Beta`, the application requests them when it opens the stream by listing `"agent.message"` in `EventDeltas`:

```go
stream := client.Beta.Sessions.Events.StreamEvents(ctx, session.ID, anthropic.BetaSessionEventStreamParams{
    EventDeltas: []anthropic.BetaManagedAgentsDeltaType{"agent.message"},
})
defer stream.Close()
```

`EventDeltas` is a slice of `anthropic.BetaManagedAgentsDeltaType`. With it set, the tutoring app receives `event_delta` events for the agent's messages. The SDK can also put the pieces together: an `anthropic.BetaManagedAgentsEventAccumulator` fed every event through `Accumulate` returns the text so far from `AgentMessageText`.